A research editor needs to budget her review time and asks how large a document will land on her desk once an analyst has run the last step of a new stock write-up. The initiating-coverage skill in Anthropic's financial-services repository specifies the output of Task 5 (Report Assembly) as a comprehensive equity research report in .docx format. It should run 30-50 pages, with 30 as the minimum, and 10,000-15,000 words, with 10,000 as the minimum. It should contain 25-35 charts embedded as images and 12-20 comprehensive tables. These figures also give her a first check: a draft of 24 pages or 8,000 words would fall below the skill's minimums, and one with 10 tables would be short of the specified range.